**`web_search_20250305` behind a format-translating gateway**

`web_search_20250305` is an Anthropic server tool, and it has no chat-completions equivalent. A gateway serving Claude Desktop on third-party (3P) that converts between API formats, such as Anthropic to OpenAI chat completions, has to handle this tool explicitly in its translation layer. When the model requests a search, the gateway runs it and emits `server_tool_use` and `web_search_tool_result` blocks in the response. Your account team can provide a reference implementation.